`description` fields in a structured outputs schema can change without invalidating the grammar cache on Claude Mythos Preview and models numbered 5.5 or lower. The Claude API compiles each schema into a grammar and caches it, and an edit limited to description text leaves that cached grammar valid. The exemption holds only when descriptions are the sole change. An edit that also alters the structure of the JSON schema invalidates the cache.